**Q: We have a bot running on the Zoom Video SDK for Linux and are about to move to a newer SDK release. Is there anything in the event-handling code I should be wary of?**

Review your delegate, the class derived from `IZoomVideoSDKDelegate` that receives SDK events. The Zoom plugin's video-sdk/linux skill, in the anthropics/knowledge-work-plugins repository, flags this interface as version sensitive. Between SDK versions, new callbacks are added, old ones may be removed, and method signatures may change. Its instruction is emphatic: "ALWAYS check `zoom_video_sdk_delegate_interface.h` when upgrading SDK versions". Compare your overrides against that header in the new release. The skill also requires every pure virtual method to be implemented, so any newly added one needs at least an empty `{}` body.